An agent that discovers datasets, reads their schemas, and runs SQL queries using natural language can be built by linking Claude with BigQuery. The connection between the two goes through Cloud API Registry. Both the connection and the agent are covered in the hands-on tutorial that Anthropic lists among its resources for Claude on Google Cloud.